A developer building a literature-review app on the Claude API splits the work: a main agent writes the synthesis, and helper requests each pull key results from one paper. Every helper copies the main agent's settings, simply because that was easiest to wire up.

Those helpers are subagents, separate requests with their own context that return only a finding. Their model and effort setting are a separate choice from the main agent's, and should be matched to the subtask. Extracting results from a paper is a different job from writing a synthesis, so the developer can test other settings for it.

The verdict comes from the whole task's seconds, quality and cost, not from the subagent's own numbers. A helper configuration that finishes faster has to be checked against the completed review before it is adopted.